**Q: Does `max_items = 0` on `anthropic_beta_bedrock_memories` fetch nothing? I wanted to use it to switch the lookup off.**

It does the opposite. In the Anthropic Terraform provider, `max_items` on the `anthropic_beta_bedrock_memories` data source is an optional number that sets the maximum number of items to fetch. When it is 0, all items are fetched, which is the same result as leaving it unset. Zero therefore removes the limit and will not turn the lookup off. To cap the result, give it the count you want, as in this example, which fetches at most 10 items:

```hcl
data "anthropic_beta_bedrock_memories" "few" {
  memory_store_id = "memstore_..."
  max_items       = 10
}
```